**Q: I assumed only Kubernetes pods count toward the client cap on a Claude Enterprise MCP tunnel, and our Docker Compose hosts are free. I'm about to add a second install to change certificate options. Am I right?**

That assumption is wrong: hosts count too. A tunnel client is a pod or a host, and the total is taken across all installs on the tunnel. When that total goes above three, one client can be refused.

The second install that you add for the certificate option change counts alongside the first, so make room before you set it up. If the tunnel has two added hosts, remove one of them first. You add it back near the end, provided that the second install has passed the setup page's tool call test.